**Spotting a temporary, automatic raise on a Claude Enterprise member's limit**

When a Claude Enterprise member's request for a higher spend limit is approved automatically, their per-user limit goes up temporarily, and Anthropic puts it back at some point after an `expires_at` time. No other kind of spend limit can carry such a raise. The Claude API exposes the raise on the `spend_limit` object through a field that callers can read but not write, and that stays `null` when no raise exists. That field is `auto_raise`.